**Reading the instructions that members saved in claude.ai and Cowork**

Members of a Claude Enterprise organization can save text as **Instructions for Claude** in claude.ai, and as **Global instructions** in Cowork. To retrieve that text programmatically, the organization uses the Compliance API. No new key is needed: the Compliance Access Key already in use works, together with the scope `read:compliance_user_data`. The capability is in beta, and some members' instructions have been withheld since January 5, 2027, so those members appear to have none. The request goes to the user preferences endpoint:

```
GET /v1/compliance/organizations/{org_uuid}/user_preferences
```